Dynamic workflows in Claude Code are meant, according to Anthropic, for problems that are too big for one pass by a single agent, especially in complex, legacy codebases. The company gives three examples: a bug hunt across an entire service, a migration that touches hundreds of files, and a plan that someone wants stress-tested from every angle before committing to it. Anthropic says the feature can handle all three end-to-end.